**Checking model coverage, zero data retention, and HIPAA eligibility**

Three checks have short answers for standard calls that generate Claude responses. Model coverage is complete: all Claude models are available. Zero data retention status is eligible, although Covered Models are subject to restrictions. HIPAA readiness status is eligible as well. The interface that these answers describe is the Messages API, reached at the `/v1/messages` endpoint.